**How far back does the published Compose file go?**

December 15, 2026 is the starting date for anyone building a history of Docker Compose deployments of Claude Enterprise MCP tunnels from Anthropic's published files. Release 3.0.0 of the tunnel stack came out that day, and alongside the first published Helm chart 3 it brought the first publication of the reference Docker Compose file.